**Decision guide: from feature to class in the Zoom Video SDK for Linux**

Most features of the Zoom Video SDK for Linux have a helper class, and some also have separate classes that represent a message, a language or a piece of information. This guide starts from the feature.

| If the app needs | Use this helper | Related classes |
|---|---|---|
| Audio controls | `IZoomVideoSDKAudioHelper` | |
| Video and camera controls | `IZoomVideoSDKVideoHelper` | |
| Screen sharing | `IZoomVideoSDKShareHelper` | |
| Chat messaging | `IZoomVideoSDKChatHelper` | `IZoomVideoSDKChatMessage` (chat message) |
| Cloud recording | `IZoomVideoSDKRecordingHelper` | |
| RTMP live streaming | `IZoomVideoSDKLiveStreamHelper` | |
| Live transcription | `IZoomVideoSDKLiveTranscriptionHelper` | `ILiveTranscriptionLanguage` (language), `ILiveTranscriptionMessageInfo` (message) |
| Phone dial-out | `IZoomVideoSDKPhoneHelper` | `IZoomVideoSDKPhoneSupportCountryInfo` (phone country info) |
| Whiteboard | `IZoomVideoSDKWhiteboardHelper` | |
| Annotations | `IZoomVideoSDKAnnotationHelper` | |
| CRC | `IZoomVideoSDKCRCHelper` | |
| Network connection | `IZoomVideoSDKNetworkConnectionHelper` | |

Three cases need extra care. The command channel is grouped with the helpers, yet its class is `IZoomVideoSDKCmdChannel`, with no `Helper` suffix. Phone features come in two directions: dial-out goes through `IZoomVideoSDKPhoneHelper`, while dial-in info is represented by `IZoomVideoSDKSessionDialInNumberInfo`, one of the session and message classes.

File transfer is the third case, because it is a category of its own with three classes. Choose `IZoomVideoSDKSendFile` for the send file interface and `IZoomVideoSDKReceiveFile` for the receive file interface. `IZoomVideoSDKFileTransferBaseInfo` is the file transfer base info class.